**Pull request: make the model configurable in the PDF question helper (Python)**

*Summary.* The helper sends a hosted PDF and a question to Claude's Messages API through the Anthropic Python SDK. This change turns the model into an argument that defaults to `claude-opus-5-6`.

```python
import anthropic

client = anthropic.Anthropic()

def ask_pdf(pdf_url, question, model="claude-opus-5-6"):
    return client.messages.create(
        model=model,
        max_tokens=1024,
        messages=[
            {
                "role": "user",
                "content": [
                    {"type": "document", "source": {"type": "url", "url": pdf_url}},
                    {"type": "text", "text": question},
                ],
            }
        ],
    )
```

*Rationale.* PDF processing is supported by every active Claude model. Valid values include the Opus IDs `claude-opus-5-6`, `claude-opus-5-5`, `claude-opus-5`, `claude-opus-4-8`, `claude-opus-4-7`, `claude-opus-4-6` and `claude-opus-4-5-20251101`; the Sonnet IDs `claude-sonnet-5-6`, `claude-sonnet-5-5`, `claude-sonnet-5` and `claude-sonnet-4-6`; and the Haiku IDs `claude-haiku-5-5` and `claude-haiku-4-5-20251001`. Also listed are `claude-fable-5-2`, `claude-fable-5-1`, `claude-fable-5`, `claude-mythos-5-2`, `claude-mythos-5-1`, `claude-mythos-5` and `claude-mythos-preview`.

*Return value.* Callers receive the full `message` object, whose `role` is `assistant`. They read Claude's analysis from the `text` blocks in `content`, and they find token consumption under `usage` as `input_tokens` and `output_tokens`, which allows comparison between runs.

*Notes for reviewers.*

- The `document` block uses a `url` source. That works only on a platform that allows URL sources and only while the organization's admin has left PDFs by URL turned on in the Claude Console.
- The page limit depends on the request's context window: 600 pages normally, 100 when the window is under 1M tokens.
- PDF support is eligible for zero data retention (ZDR), although Covered Models are subject to restrictions, so that eligibility should not be described as unconditional.